A property manager reviews a maintenance log that she keeps inside Claude. Some repairs look late, one total seems too high, and a colleague needs a note about a particular row.

Claude Sheets, in beta on Pro, Max, Ultra, Team, and Enterprise plans, gives her four ways to work in that spreadsheet. She can ask Claude for a change, such as "Highlight anything that's overdue." She can ask about a range by selecting cells, right-clicking, and selecting "Ask Claude." She can edit directly, typing in cells and writing formulas with over 250 functions. She can also add comments on cells for her team.

For a comment to reach Claude, "Send to Claude" must be checked when she writes it. Comments aren't available to people from outside her organization, and work that Claude does counts toward usage limits.